**When the format must not vary**

API responses and data formats are examples of output with strict requirements. For such cases a skill can state its template firmly and define every part's contents. One sample does so by opening with "ALWAYS use this exact template structure:" and then asking for an executive summary of one paragraph, key findings as bullets with supporting data, and a numbered list of specific actionable recommendations. This is the strict variant of the Template Pattern, shown in `output-patterns.md`, a reference of the skill-creator skill in Anthropic's anthropics/financial-services repository.